**Q: I set `permissions.blockReadsOutsideWorkingDirectories` to `true` in Claude Code. Does that only affect Claude's file tools, or can a shell command still `cat` things in my home folder?**

With sandboxing on, the block extends to sandboxed commands. They lose read access to your home directory and to `/Users`, `/home`, `/root`, `/Volumes`, `/mnt`, `/media`, `/run/media`, and `/srv`, though Claude Code re-opens some paths, such as your working directories.

In three cases the block doesn't reach sandboxed commands, while Claude's file tools continue to enforce it:

- Filesystem isolation is turned off with `sandbox.filesystem.disabled`.
- `allowManagedReadPathsOnly` is set.
- The path of the directory where you launched Claude Code includes a glob character such as `*`, `?`, or `[`.

The setting needs Claude Code v2.1.257 or later.